Indexing `messages[0]` works today but is fragile when an Inference hooks AI security server (Claude Enterprise only) inspects Claude's tool calls. The array currently contains one `assistant` message, yet earlier messages may be added in front of it later. In Python, with `frame` as the parsed request body:

```python
if frame["type"] == "tool_call":
    latest = frame["messages"][-1]
    calls = [b for b in latest["content"] if b["type"] == "tool_use"]
```

The blocks keep the order the model produced, may sit beside `text` blocks, and each include `tool_info`. Earlier conversation arrived in the prompt frame sent before that model call, which is why this request, the tool call frame, omits it.